**I've been avoiding plan mode and skills in Claude Code because I figured their instructions rewrite the system prompt and kill my cache. True?**

No. Plan mode and skill loading both add their instructions as conversation messages at the end of the request, so the cached prefix (the already-processed start of the request) stays intact.

The exception is a model switch, since each model has its own cache. With `opusplan`, toggling plan mode can move you between Opus and Sonnet. Likewise, when a skill's `model` value applies and differs from the session's current model, that turn reads the conversation history with no cache hits.